**Can I re-allow the MCP and authorization server hosts early, so agents recover faster? Our self-hosted Claude Managed Agents rollback target supports workload authorization grants.**

Those hosts come last. For the rollback, the host of each `wag` credential and authorization server is kept out of the `mcp` lists, `CMA_MCP__ALLOWED_HOSTNAMES` and any other setting that blocked startup. On a release with grants (beta), finish this work first:

- Set `agent_identity.wag`.
- Replace each missing or changed `wag` credential.
- After a restore, repeat every deletion made after the backup.
- After a restore, stop again any agent's access that you had stopped.

Only when all of those that apply are complete do you put the removed hosts and entries back.